**Claude Code: "This service doesn't accept sign-ins from Claude Code"**

`This service doesn't accept sign-ins from Claude Code` is a Claude Code sign-in message whose listed remedy is to use pre-configured OAuth credentials. `Incompatible auth server: does not support dynamic client registration` shares that remedy; its text reports an auth server with no support for dynamic client registration. For either wording, the Claude Code error reference sends the user to the topic "Use pre-configured OAuth credentials".